A process development scientist has two kinds of results from a cell culture run: a cell size histogram produced by the instrument's algorithm and a viability percentage computed from counts. He is unsure whether they share a home.

They do not. In the Allotrope Simple Model (ASM) hierarchy of the Field Classification Guide, from the instrument-data-to-allotrope skill in Anthropic's bio-research plugin, the `processed-data-aggregate-document` contains `processed-data-document[]` entries. Each entry has a `data-processing-document` with the processing parameters, plus the processed results. The separate `calculated-data-aggregate-document` contains `calculated-data-document[]` entries.

The histogram results from an algorithm, so it is processed data under `cell-diameter-distribution`. Viability is computed from other measurements, so it is calculated data, which the guide structures like this:

```json
{
  "calculated-data-name": "viability",
  "calculated-result": {"value": 95.2, "unit": "%"},
  "calculation-description": "viable cells / total cells * 100"
}
```